**`anthropic-version` and `anthropic-workspace-id` on Create Agent**

`anthropic-version` and `anthropic-workspace-id` are two request headers accepted by Create Agent, the Claude API endpoint at `POST /v1/agents` that creates an agent in Claude Managed Agents. Each takes a string, and each is optional. They sit alongside `anthropic-beta`, which works differently: the endpoint is in beta, so that header must carry `managed-agents-2026-04-01`.